**`workflows.predefined_agents` inherits nothing from `subagents`**

`workflows.predefined_agents` lists the saved agents that a workflow may use in Claude Managed Agents (beta). It is kept apart from `subagents.predefined_agents`, which lists the saved agents available for direct delegation, and an entry in either one is never carried over to the other. An agent wanted in both roles therefore has to be written into both lists. Entry forms and rules are identical for the two. Both live in a `multiagent` block of type `multiagent_20261001`, a type that Amazon Bedrock does not provide.